A starting price of $0.10 input / $0.50 output per million tokens can still come with 1M tokens of context and up to 128K tokens of synchronous Messages API output. The Claude model with that combination is Claude Haiku 5.5. It offers adaptive thinking steered by an effort parameter that defaults to `medium` on the Claude API, and its knowledge is most reliable through June 2026.